`role_arn` is an optional body parameter of Create Session (Amazon Bedrock), the beta Claude Managed Agents endpoint `POST /anthropic/v1/sessions`. It names the IAM role in your account that the session runs as, in up to 2048 characters. It is the older name for `execution_identity`, and every rule of that field applies to it. Two mistakes cause a 400 error: sending both fields in one request, and sending `role_arn` as an empty string, which is not treated as omitting it.

```json
"role_arn": "arn:aws:iam::123456789012:role/session-role"
```